**Are current memory notes overwritten when history comes from claude.ai?**

Notes that already exist in Claude Desktop running in third-party (3P) mode stay in place when claude.ai memory is copied in; nothing is swapped out for the incoming notes. It can also happen that no memory arrives at all, which is the result whenever an administrator has disabled memory. Both behaviors belong to the memory portion of the claude.ai import, which version 20.10192.0 or later offers as **Bring Claude’s memory too** in the wizard's **Review** step.